Three order-by values are defined for the Claude API's beta organization analytics cost endpoint, known as "Get Cost By Dimension" and reached at `/v1/organizations/analytics/cost`. They are the following strings:

- `"amount"`
- `"list_amount"`
- `"time"`

The type that takes one of these three values is named `BetaAnalyticsCostOrderBy`, listed in the API reference under the heading Beta Analytics Cost Order By.